# Worked example: checking image limits and tokens for a one-shot request to Claude on Vertex AI

A developer wants Claude, running on Google Cloud's Vertex AI, to count marbles in a photo. She chooses one-shot prompting, which means supplying one solved example before the real question. With images, that takes several image-text pairs in a single message:

```
[Image of 11 marbles]
The image above has 11 marbles in it.

[Image of 12 marbles]
How many marbles are in this image?
```

In Claude Academy's Vertex AI course, adding an example like this significantly improved accuracy on the target image. It also turns the request into a two-image request, so she checks it against the limits that the course gives.

| Check | Limit | Her request |
|---|---|---|
| Images per request, across all messages | 100 | 2 |
| Size per image, after base64 encoding | 10MB | Both under |
| Height or width, one image sent | 8000px | Does not apply |
| Height or width, multiple images sent | 2000px | Applies |

Her target photo is 3000px wide. Sent alone it would fit under 8000px, but next to the example it exceeds 2000px, so she resizes it to 1500 × 1000.

Next she works out the token count. Each image counts as tokens according to its dimensions, with each quotient rounded up:

tokens = ⌈width / 28⌉ × ⌈height / 28⌉

- Example photo, 800 × 600: 29 × 22 = 638 tokens
- Target photo, 1500 × 1000: 54 × 36 = 1,944 tokens

Together the two images account for 2,582 tokens.